What happens if a member invites Claude to another Slack channel after the organization has limited Claude Tag to approved channels? Claude remains off there. The newly invited channel takes its on-or-off state by inheritance from the organization's default, which an owner has already switched off in claude.ai. That default is the **Enable Claude Tag in Slack** setting.